**Worked example: a weekday brief for an account executive in Claude Cowork**

Priya sells software and uses Claude Cowork to prepare for her day. She starts from Anthropic's ready-made Sales plugin, a bundle of connectors (links to work tools) and skills (instruction files for repeatable tasks). It pairs HubSpot, Close, Clay, ZoomInfo and Fireflies, plus Slack, with skills for account research, call prep, pipeline reviews and competitive battle cards. Her colleague in product management uses the Product plugin, which pairs Atlassian (Jira and Confluence), Linear, Notion and Slack with skills for feedback clustering, PRD writing, sprint updates and competitive teardowns.

**Using a skill.** Priya types, "Help me prepare for my call with this account." She names no skill, because Claude can recognize when one applies and load it. Naming a skill directly, in the form /skill-name, also works.

**Making her own.** Each morning she asks Claude to look over her open deals in HubSpot and relevant Slack threads, then write a brief in her preferred layout. One day she runs this workflow as usual and, when it is finished, asks Claude to create a skill from it. The built-in skill-creator records the steps, her template and where the sources are located. The brief now takes one prompt.

**Removing the last prompt.** A scheduled task runs a prompt at a set time and has access to everything the user has connected. Priya asks Claude, in an ordinary conversation, to run her brief skill every weekday at 9am. From then on it runs without her starting it.